**After a long back-and-forth, Claude finally reviews vendors the way we want. Can I save that so it runs with our standards next time?**

Yes, save it as a custom skill. In Claude Cowork, first tell Claude your own rules for the vendor review, such as your deal-breaker controls and your memo format. Then, in the same task, send a prompt like this:

```
Make what we've done in this task so far into a skill called /vendor-risk.
```

Review the skill afterward, and save it if Claude hasn't already done so. It takes a few minutes of conversation, and from then on `/vendor-risk` runs with your standards.